If a member can't be removed from a Claude Platform workspace, look at the role that they hold in the organization. Removal from a workspace isn't possible for two groups, both of which get access to every workspace automatically. Those groups are organization billing members and organization admins, and the restriction applies while the person keeps that organization role.